**Q: Creating an agent in Claude Managed Agents. Do I nest the config under an `agent` key in the request body?**

Leave the wrapper out. The Managed Agents agent API at `/v1/agents` is flat, which means `name`, `model`, `system`, `tools` and the remaining fields all sit at the top level of the object. There is no `agent:{}` sub-object around them. A correctly shaped JSON body for `POST /v1/agents` looks like this:

```json
{
  "name": "Release notes writer",
  "model": "claude-opus-5-6",
  "system": "You turn merged changes into clear release notes."
}
```

If you add `tools`, `mcp_servers`, `skills` or `metadata` later, place them beside `name` and `model` at that same level.